Which credential checks a queue or halts a work item in a self-hosted Claude Managed Agents environment? The answer is your API key, sent as `x-api-key`, and not the environment key that workers run with. Include the beta header `managed-agents-2026-04-01` too. Both rules follow from these being control-plane operations, namely `stats` at `GET /v1/environments/{id}/work/stats` and `stop` at `POST /v1/environments/{id}/work/{work_id}/stop`.